"`tool_use` ids were found without `tool_result` blocks immediately after" begins the Claude API error about unanswered client tool calls. In a turn mixing server tools (run by the API) with client tools (run by your code), it fires earlier than the error about an unresolved server tool call. Its triggers are content placed ahead of the results, results for only some of the client `tool_use` IDs, or a follow-up with no `tool_result` blocks at all.

```text
`tool_use` ids were found without `tool_result` blocks immediately after: toolu_01PjgRJLbXrXEMZwDNYLnBqk. Each `tool_use` block must have a corresponding `tool_result` block in the next message.
```